Sales engagement, with the placeholder `~~sales engagement` as its shared name across plugins, is a connector category in Anthropic's sales plugin. Outreach and Apollo are the two included servers for it, and Salesloft is listed as another option. Apollo is not limited to this category, since the plugin also includes it under data enrichment (`~~data enrichment`).